# From notebook to service: reshaping a Claude Managed Agents prototype in Python

A notebook that tries out Claude Managed Agents (beta) often creates an agent (the saved configuration) and a session (one run of it) in the same cell. Copied into a web service, that cell puts `agents.create()` at the top of the hot path. Two costs follow directly: each invocation leaves another orphaned agent behind, and each one waits through the create latency for no benefit.

The fix is to split setup from runtime. Agent creation moves into a setup script or behind a guard, and the result is persisted in a config file, an environment variable or a secrets manager. In this Python sketch, `load_config` and `save_config` are the application's own helpers.

```python
# setup
agent_id = load_config("agent_id")
if agent_id is None:
    agent = client.beta.agents.create(
        model=MODEL,
        system=SYSTEM_PROMPT,
        tools=TOOLS,
        # other agent fields omitted
    )
    save_config("agent_id", agent.id)
    save_config("agent_version", agent.version)
```

```python
# every run
session = client.beta.sessions.create(
    agent=load_config("agent_id"),
    # other session fields omitted
)
```

The setup block saves `agent.version` next to `agent.id`, since both values from the create response should be stored. The runtime block only loads the ID and starts a session.

While deleting the old creation call, it is tempting to move its arguments down into the session call. That is a mistake: `model`, `system` and `tools` are not top-level fields of `sessions.create()`. They stay in `agents.create()`, as do `mcp_servers` and `skills`. A run that needs different values gets them by overriding the agent configuration for that one session.